**A turn counter that suddenly counts too high**

Samuel wrote a Claude Code mod, an add-on built on hooks, that counts the turns in his own conversation. After an update, the number jumped whenever Claude delegated work.

Claude Code 2.1.299 (October 14, 2026) changed the `turn.start` mod hook to also hear subagents' and teammates' turns, not only the main loop's. The turns are told apart by `e.agentId`, which is absent on the main loop. Samuel restores his old count by ignoring events where `e.agentId` is present.

Two other mod hooks gained abilities in that release. The `skill.prompt` hook began receiving the skill's frontmatter, source, plugin name and file path. The `session.append` hook gained a `queue` door, which lets a mod make the transcript's queue records differ from the prompt as sent.